**How to send a message from one Claude Code session to another**

These steps rely on changes in Claude Code 2.1.229 (August 12, 2026) and 2.1.232 (August 13, 2026). Run `claude --version` first to see which release is installed.

1. **Check the name of the session you want to reach.** Version 2.1.232 made interactive sessions on one machine keep unique names. If you start or rename a session with a name that another live session already holds, Claude Code gives it a `name-word-word` variant and tells you, so the final name may differ from the one you typed.

2. **Mention the session in your prompt.** The same release let you type `@` followed by another Claude session's name. Claude then uses its `SendMessage` tool to reach that session directly. When a bare name exactly matches one live session, `SendMessage` delivers to it. Before 2.1.232 it asked to confirm with a ref first.

3. **Decide what the receiving side does with incoming messages.** Open `/config` and find "Messages from your other sessions", a row added in 2.1.232. It sets whether inbound cross-session messages are accepted, held or refused. A second row, "Dialog expiry", arrived in the same release.

4. **Read the labels when Claude lists sessions.** Version 2.1.229 changed the `ListAgents` tool so that it marks disconnected Remote Control sessions as `offline` and labels your cloud sessions as `cloud`.

5. **Resume Remote Control if needed.** Version 2.1.229 also documented the command that resumes the most recent Remote Control session:

```
claude remote-control --continue
```